**Up to 16 labels, unordered, possibly none (Inference hooks file frames)**

Checking only the first Microsoft Purview sensitivity label on an upload is unreliable, because an AI security server can receive as many as 16 and their order is not set. Zero entries is valid too and means Anthropic found no label. Neither result proves the file's history, since labels are just text that any editor of the file can alter or remove. For Claude Enterprise organizations using Inference hooks file checks (beta), the list is `labels`, included when `sensitivity_labels.type` is `found`.